**Which event tells me the agent refused? I can't find a dedicated one.**

Only an idle reports it. In a Claude Managed Agents session with async tools, look at each `session.status_idle` event for `stop_details.type` equal to `refusal`, including idles whose stop reason is `requires_action`. Read `session.error` events as well. In Python:

```python
if event.type == "session.status_idle" and event.stop_details:
    refused = event.stop_details.type == "refusal"
elif event.type == "session.error":
    print(event.error.message)
```

A refusal or an error can stop the agent while the scripts it started stay open, and the idle might then never arrive. A `running` session that has gone quiet can need a `user.message` or a `user.interrupt` from you, and the interrupt ends those scripts.